**Engineering and Data Teams in Anthropic's "The AI investment firm"**

Anthropic's guide "The AI investment firm" has a back-office chapter on engineering, data, and security. According to the guide, engineering and data teams build the systems that the other teams' agents depend on, and they work with Claude more than any other team at the firm. Their work with Claude takes two forms. They write code with it, and they rebuild the firm's systems and data so that agents can work with those systems too.

The chapter sorts this work into four main use cases:

1. Running Claude Code under the firm's controls
2. Building systems for agents as well as people
3. Modernizing legacy systems
4. Working with Claude across the software lifecycle

The first use case concerns who works in Claude Code and on what terms. Developers and quants (quantitative specialists) use it with three things in place: per-user attribution, sandboxing, and a shared library of approved skills. The guide adds that the audience is widening, since analysts, operators, and support staff are starting to work in Claude Code too.

The fourth use case concerns what Claude does for engineers. The guide says that they work with Claude at each stage of the software lifecycle. Claude writes code and produces unit tests and smoke tests along with it. It also reviews changes and checks those changes for security issues.

The first and fourth use cases deal with how the firm's people work with Claude on code. The second and third deal with the firm's systems, both the new ones being designed and the legacy ones being modernized.